**Finding every worker inside one session**

"How many workers are active in this job, and which are they?" The operations lead at a property-management firm asks this about their lease-review tool, where one session hands different buildings to different subagents. The developer has been counting names in a text log and keeps getting different totals.

Claude Managed Agents, a beta, represents this split as session threads. A thread is the event stream of one subagent in a multiagent session, so listing the threads gives the roster:

```http
GET /v1/sessions/{session_id}/threads
anthropic-beta: managed-agents-2026-04-01
```

This operation is ListThreads. Its results are paginated, so a count is complete only after every page has been fetched. The request also needs an `anthropic-version` header and an API key. Python and TypeScript code can call `client.beta.sessions.threads.list`, and the SDK sets the beta header itself.